Structured data, coaching opportunities and closed deals are the three results that one Claude marketplace listing says can come from every customer conversation. The listing adds that a user can get them without leaving Claude. This claim is made for the Attention connector, a marketplace entry concerned with sales calls and other client conversations, and it comes from Attention's own listing page.